Marisol sells industrial packaging, and her days run from morning call preparation to late-afternoon forecast notes. She wants one assistant that follows her through all of it, and she prefers a desktop app to a terminal.

The Sales plugin in Anthropic's GitHub repository anthropics/knowledge-work-plugins fits that. It is primarily designed for Cowork, Anthropic's agentic desktop application, and it also works in Claude Code. A plugin in this repository bundles the skills, connectors, slash commands and sub-agents for one job function, and this one covers selling. According to its README, it helps with the whole sales day: prepping calls, summarizing and following up, researching accounts, working deals, reviewing pipeline and writing the forecast. Marisol can use it in Cowork, while a colleague who works in Claude Code can use the same plugin there.